**What does the NIH/FDA protocol template in Anthropic's healthcare repo expect sites to do about keeping records?**

The clinical-trial-protocol skill in Anthropic's anthropics/healthcare repository uses the NIH/FDA protocol template for Phase 2 and 3 trials run under an Investigational New Drug (IND) or Investigational Device Exemption (IDE) application. Section 10.1.9 of that template, "Data Handling and Record Keeping", states that each participating site will maintain appropriate medical and research records for the trial. Those records are to be kept in compliance with International Conference on Harmonisation Good Clinical Practice (ICH GCP) and with the regulatory and institutional requirements that protect the confidentiality of participants. The template tells authors to leave the 10.1.9 heading itself without text and to describe data handling under its subheadings.